**Q: Do I need a special client class in the Anthropic Python SDK to authenticate through Okta, or different calls for sending messages?**

A: Neither. You keep `anthropic.Anthropic` and give it a `WorkloadIdentityCredentials` object, which sets it up for Workload Identity Federation.

```python
import os
import anthropic
from anthropic import WorkloadIdentityCredentials

client = anthropic.Anthropic(
    credentials=WorkloadIdentityCredentials(
        identity_token_provider=fetch_okta_token,
        federation_rule_id=os.environ["ANTHROPIC_FEDERATION_RULE_ID"],
        organization_id=os.environ["ANTHROPIC_ORGANIZATION_ID"],
        service_account_id=os.environ["ANTHROPIC_SERVICE_ACCOUNT_ID"],
        workspace_id=os.environ.get("ANTHROPIC_WORKSPACE_ID"),
    ),
)

message = client.messages.create(
    model="claude-opus-5-6",
    max_tokens=1024,
    messages=[{"role": "user", "content": "Hello, Claude"}],
)
```

Here `fetch_okta_token` is a function you write. It calls Okta's `/v1/token` endpoint and returns the Okta access token as a string. Pass the function itself, without parentheses, since the SDK calls it again whenever the Anthropic access token nears expiry. After construction, `client.messages.create(...)` works in the ordinary way.